**The `read_only` field and similarly named Claude Tag features**

`read_only` on a Claude Tag domain entry, a Bundle rule that allows or blocks requests, marks an entry that the Claude Tag API can read but can't update or delete. It has no connection to Claude Tag read-only mode. It is also unrelated to the **Read-only** label in claude.ai, which describes an entry's allowed methods. The Claude Tag API is in beta and available to Claude Enterprise organizations only.